The IT manager of a family-owned construction supplier is eager to try AI, but her honest self-assessment of the company came to only 12 points. She wants to know what has to happen first. The assessment was the readiness matrix in Anthropic's Enterprise AI Transformation Guide, which scores eight dimensions from 1 to 6 each. A total of 8-15 points is Building Readiness, the lowest of three bands. For this band the scoring guide sets an order: secure executive sponsorship and establish governance, and only afterward launch 1-2 narrow pilots. Her next steps are therefore to win an executive sponsor and put governance in place. Once both exist, she can run one or two tightly scoped pilots. The 3-5 strategic pilots advised for Moderate Readiness apply to scores of 16-29.